Bounces at volume can damage a business owner's sending domain for months, and that damage reaches the owner's real customer mail. To limit the risk, prospects with inferred email addresses are marked, put before the owner as their own group for approval, and never mixed into a send batch alongside verified addresses. Claude receives these instructions from grow-pipeline, the lead-generation and outreach skill in Anthropic's small-business plugin.